**Q: Since Claude for Foundation Models runs through an Apple framework, Apple's servers relay my prompts to Anthropic, right?**

No, Apple does not relay them. With Claude for Foundation Models, the beta Swift package that exposes Claude through Apple's Foundation Models framework, requests travel directly from your app to the Claude API. Apple is not in the request path, and it sees neither the prompts you send nor the responses Claude returns. The framework supplies the programming interface you write against, namely `LanguageModelSession`, but using that interface does not put Apple between your app and Claude.